A request like "analyze the bioethics of organ donation from multiple perspectives" or "optimize this algorithm for better performance" depends on deep reasoning, not on recent information from the web. Debugging code, working through a mathematical problem, and examining a philosophical concept share that trait. In Claude, such tasks are where extended thinking shines, because it gives room to weigh several angles ahead of a conclusion.